Before rolling out automated triage, a customer success director wants to know where Claude acts and where it holds back. Her worry runs both ways: a pattern of similar reports going unnoticed, or tickets being combined without anyone checking.

Claude Academy's escalation-triage example for Claude Tag shows both cases, using four escalations posted one Tuesday. Claude Tag had been given triage as a standing responsibility and replied in each escalation's own thread. It mentioned Zoe, the person who receives P1 pages, because three related reports made one escalation a P1. It also flagged a likely duplicate ticket and left the merge to a support agent, and the replies it drafted were for an agent to send.

For the director's own team, the accompanying habit is to open the ticket Claude matched before merging anything.